Each kind of Pinterest task has its own named component in one Claude plugin. Account connections belong to `connect-pinterest`, writing and publishing a Pin to `create-pin`, and board organization to `manage-boards`. Analytics and trends are read by `pinterest-insights`, the panel beside the chat is opened by `pinterest-workspace`, and the content calendar is planned by `plan-pin-schedule`. A content manager called `makebox-pinterest-manager` is included too. All seven come in the MakeBox for Pinterest plugin.